**Decision guide: which check fits a Claude prompt or RAG pipeline?**

The Claude Cookbook's Retrieval Augmented Generation (RAG) guide, published July 2, 2024, points to several kinds of testing. RAG supplies Claude with retrieved documents so that it can answer domain-specific questions.

**The question is whether a prompt holds up.** Anthropic's Evaluation tool for prompts fits this need. The guide's evaluation output names its two key benefits: identifying edge cases where a prompt might falter, and ensuring consistent performance across different test inputs.

**The question is whether retrieval works.** Use the retrieval metrics, which the guide measures independently of the final answers. Its Level 2 summary indexing pipeline scored average precision 0.4533, average recall 0.7142, average F1 0.5546 and average Mean Reciprocal Rank (MRR) 0.7733.

**The question is whether the final answers are complete.** Run the end-to-end evaluation, in which a judge model compares each answer with a reference. Level 2 reached an accuracy of 0.79 over 100 questions. The test is strict about omissions: the judge marked partly correct answers false when a critical element was missing, as when an answer gave one of two expected methods or left out RLHF (reinforcement learning from human feedback).

**Time or tokens are limited.** The full 100-question Level 2 run took about 8 minutes 37 seconds, near 5 seconds per question. Full evaluations may hit rate limits depending on usage tier, and the guide suggests skipping the end-to-end evaluation to conserve tokens.

All scores and timings here come from the recorded run, with Claude 3 Haiku generating and Claude 3.5 Sonnet judging. Current models are expected to yield different absolute values.